An email from the agent team at a drone mapping company contains a fresh set of public keys. The administrator plans to append them to the old ones during next month's maintenance window.

That plan breaks the rule for workload authorization grants, the JWTs that a self-hosted Claude Managed Agents deployment signs and trades for access tokens. To verify them, the authorization server trusts two things obtained from the deployment's operator: the deployment's issuer URL and the key set at its `jwks_uri`.

How the keys stay current depends on how they arrive:

- **Pasted:** replace the key set at once with each whole new set. If a client is registered for the deployment, replace its copy too.
- **Fetched:** hold the key set for no more than 5 minutes.

This administrator pastes keys, so she swaps in the complete new set today, in both places.